**How do I see the effective Claude Tag settings for a Slack workspace, defaults included?**

*"I'm building an admin view and want the settings that are really in force in a workspace, not a pile of nulls. Do I have to merge the org defaults myself?"*

You don't. Pass `include_inherited=true` to the Claude API's beta Get Slack Workspace endpoint. `settings` then holds what applies in the workspace with the organization's Slack defaults accounted for, and each member of `sources` tells you which level its value comes from.

```bash
curl "https://api.anthropic.com/v1/organizations/claude_tag/slack_workspaces/$ID?include_inherited=true" \
    -H 'anthropic-version: 2026-10-21' \
    -H 'anthropic-beta: experimental-claude-tag-2026-10-21' \
    -H "Authorization: Bearer $ANTHROPIC_API_KEY"
```

Handle HTTP 503 in your code. If one of the settings levels could not be read, the request fails with that status instead of resolving values against it.